A plant whose ERP system comes from Infor is not automatically served by the ERP connector of the Claude for Manufacturing plugin. The only Infor product that the connector handles is M3. Two other Infor products are named as separate from M3 and outside the connector, remaining in the `custom-connector` registry instead: Infor CloudSuite Industrial and Infor LN.